**If my PM reads only the first page of a report from the earnings command in anthropics/financial-services, what will they see?**

The template in the equity-research plugin's earnings command, in Anthropic's anthropics/financial-services repository, makes page 1 the earnings summary. Under the title it puts the rating with the new and prior price target, shown with placeholder values as:

```
Rating: BUY | Price Target: $XXX (from $XXX)
```

Next comes a "KEY TAKEAWAYS" list, whose sample bullets touch on revenue, EPS, full-year guidance and the thesis. Below that is a "RESULTS SNAPSHOT" table with columns for Metric, Actual, Consensus and Beat/Miss, and rows for revenue, EPS and gross margin. The gross margin difference is expressed in basis points, written `+XXbps`, while revenue uses a percent and EPS a dollar amount.